**Side by side: top-level `system` and a `role: "system"` message in the Claude API (TypeScript)**

Both mechanisms give Claude system-level instructions through `client.messages.create`. They differ in timing, position and availability.

| | Top-level `system` | `{role: "system", ...}` in `messages` |
|---|---|---|
| Holds | The system prompt | Operator instructions that arrive mid-conversation |
| Form | A plain string, or an array of text blocks | One entry appended to `messages` |
| Position | Its own request parameter | After a user message, or after an `assistant` message ending in server-tool use |
| What may follow | Not applicable | Nothing, or an `assistant` turn |
| At `messages[0]` | Not applicable | Never allowed |

The string form covers simple cases, such as `system: "You are a helpful coding assistant. Always provide examples in Python."`. A stable prompt that should be cached uses the array form with a cache marker:

```typescript
system: [
  { type: "text", text: STABLE_SYSTEM, cache_control: { type: "ephemeral" } },
],
```

Prompt caching matches on the prefix of a request, so rewriting that text partway through a conversation invalidates what follows the change. An appended system message avoids the edit: the top-level prompt stays as it was, the cached prefix survives, and the new instruction still speaks with operator authority.

The right-hand column is gated by model and not by a beta flag. The TypeScript SDK sends it through the ordinary `client.messages.create` with no beta header. A model without support for mid-conversation system messages answers with a 400 error that reads `role 'system' is not supported on this model`.